**Upgrading from Sonnet 5.5 to Sonnet 5.6. Any platform where that costs us async compaction?**

Amazon Bedrock. Claude Sonnet 5.5 is on its background compaction list, and Claude Sonnet 5.6 is not. Everywhere else the upgrade keeps the feature: Sonnet 5.6 supports background compaction (beta, with summaries generated while the conversation keeps running) on the Claude API, Amazon Bedrock (bedrock-runtime), Claude Platform on AWS, Claude Models on Google Cloud (Google managed), Microsoft Foundry (hosted on Anthropic) and Microsoft Foundry (hosted on Azure). The two Bedrock entries are easy to confuse. Sonnet 5.6 is listed on bedrock-runtime, where the feature is available through the InvokeModel API with the beta `compact-2026-09-04` in the request body.